A host called by your Claude Code sessions may report that it received `secret:<id>` itself, the reference text, through the self-hosted Agent Proxy. This is one of the errors that can turn up during proxy setup. The remedy is to re-enter the credential and, while doing so, tick the checkbox labeled **Use secret references from your self-hosted agent proxy**.